Message threads and Resumable Messages both set conditions on `fallbacks`, the field for the Claude API's server-side fallback beta.

- Message threads: send `fallbacks` on every request of a thread or on none. A turn written by a fallback model isn't stored, and the API might skip a fallback model.
- Resumable Messages: the fallback model starts the interrupted text again. A request that resumes after `max_tokens` or the server timeout gets no fallback.